Arjun, a library author, needs to tell one special kind of dictionary from ordinary ones in TypeScript while it still behaves as a plain object. The port of toml 0.10.2 met this problem, and amendment A1 (post-inventory) to the run1-toml Translation Rulebook in anthropics/code-migration-kit-with-claude-code solved it.

The `InlineTableDict` sentinel at `decoder.py:631` uses dynamic multiple inheritance at line 644, which TypeScript cannot express. A1 mapped it to a Symbol brand set on the plain object:

```ts
const INLINE_TABLE = Symbol('toml.inline_table')
```

The function `isInlineTable()` checks for the brand. A brand was chosen over a class because the value must satisfy both `isTable()` and the rulebook's mapping of dict to plain object. The gap surfaced as an UNKNOWN inventory row at `encoder.py:227` and was confirmed by skeptic review.